# `traces.max_content_bytes` and its per-language spellings

`traces.max_content_bytes` sets the content limit for OpenTelemetry spans in the Anthropic SDK, which is the amount of content a span holds in Full content mode before it gets shortened. Several SDK languages spell the option differently:

- TypeScript, Java, and PHP: `traces.maxContentBytes`
- C#: `Traces.MaxContentBytes`
- Go: `option.WithOpenTelemetryTracesMaxContentBytes()`

The default limit for a Full content span is 0.75 MB.